Every Monday an operations coordinator sets a phone alarm so she remembers to ask Claude for the same weekly summary. She would prefer that it ran without her reminder.

Claude for Government covers this with **Scheduled tasks**, a setting under **Product availability** on the **Config** page in the admin portal. It lets members set up tasks that Claude runs on a schedule, and it is on by default. It applies to Claude Desktop 2.110.0 or later and to Claude Code. Earlier Claude Desktop versions ignore the setting.

Administrators should know that the switch reaches beyond the desktop app. Turning it off also turns off scheduling in Claude Code, such as `/loop`. An organization owner who disables it with office staff in mind removes that scheduling from the developers it applies to as well.